An early-ending error result in Claude Managed Agents (beta, header `managed-agents-2026-04-01`) is a `user.custom_tool_result` event with `is_error` set to `true`. In a session with async tools, the script that made the call receives the error, and the agent's other scripts continue. The client chooses its own time limit for each call that its code answers and ends the call at that limit. Since the agent might call the tool again afterward, a repeated call has to be safe.